A single quarter is enough, in Anthropic's view, for a life sciences organization to build a foundation for AI, demonstrate value with real users and win a mandate to expand, all while keeping the rigor that regulated science requires. The quarter breaks into three 30-day phases named "Start and scaffold," "Prove" and "Scale," covering Days 1–30, 31–60 and 61–90. This is the pilot roadmap in the Enterprise AI Transformation Guide for Life Sciences.